**Timeline: Claude Design moves into Claude (December 2026)**

**December 1, 2026.** Anthropic posted an entry on the claude.com changelog titled "Claude Design has moved into Claude." The entry announced that Claude Design, which had its own standalone site at claude.ai/design, now lives inside Claude as an artifact type. That artifact type is on every plan.

**As of December 1, a staged rollout.** The option that carries a project from the standalone site into Claude is called Move to Claude. When the entry was published, Move to Claude was rolling out to paid plans in stages. Its arrival also affects design systems. Once Move to Claude reaches an organization, any of its design systems that have already moved become read-only on the standalone site.

**Before December 14, 2026.** The changelog tells users to move or download their projects ahead of this date. For anything that can't be moved into Claude, the way to keep it is for its owner to download it as a ZIP, and that download has to happen before December 14.

**December 14, 2026.** According to the changelog, the standalone site at claude.ai/design closes on this day, thirteen days after the announcement.

The phrases "every plan" and "paid plans" describe different things in this announcement. The first is where Claude Design exists as an artifact type inside Claude, and the second is where the Move to Claude option was rolling out.